**The `id` of a federation rule**

`id` is the field that identifies the rule in the `FederationRule` object returned by the Claude API's Update Federation Rule endpoint. The example 200 response gives it the value `fdrl_01SDCCSbTxrXDpWc1phhtcfK`, which begins with the prefix `fdrl_`. The endpoint's path, `POST /v1/organizations/federation_rules/{federation_rule_id}`, takes the ID of the rule to update as its `federation_rule_id` parameter.

```json
{
  "id": "fdrl_01SDCCSbTxrXDpWc1phhtcfK"
}
```